**Q: Apart from the per-person collaborator calls, how do I look at or change a Zoom doc's general access setting through the API?**

The Zoom Docs API exposes it at `/docs/files/{fileId}/general_access_setting`, under the General Access tag. The Zoom plugin's endpoint reference in Anthropic's knowledge-work-plugins repository lists two methods for that path. GET retrieves the file's general access setting and is named `GetFileGeneralAccess`. PATCH modifies the setting and is named `ModifyFileGeneralAccess`.

```
GET   /docs/files/{fileId}/general_access_setting   GetFileGeneralAccess
PATCH /docs/files/{fileId}/general_access_setting   ModifyFileGeneralAccess
```

These two operations are grouped apart from the four Collaborator operations, which sit under `/docs/files/{fileId}/collaborators`.